Marcus builds websites for an agency where his work starts from `develop` rather than from `main`, the repository's default branch. He asks Claude Code for a cloud review without saying what to compare against, and the error complains about `main`, a branch he never mentioned.

The command he ran, `/code-review ultra`, starts an ultrareview, which reviews the diff between his branch and a base branch. With no base branch passed, Claude Code compares against the repository's default branch. When it refuses because the two share no commit (a merge-base), the `Could not find merge-base` error suggests naming the base explicitly:

```text
Could not find merge-base with main. Pass the base branch explicitly (e.g. `/code-review ultra develop`) or make sure you're in a git repo with a main branch.
```

Because `develop` is his real base, Marcus reruns the review this way:

```text
/code-review ultra develop
```